A tech lead keeps finding bugs where the browser code expects one shape of data and the server sends another. She wants to see how a written specification might prevent that drift. The Canopy build plan, `prompts/canopy/BUILD_PLAN.md` in Anthropic's archived repository anthropics/riv2025-long-horizon-coding-agent-demo, tackles it with one shared package.

In the plan for Canopy, a JIRA-like project management app, the `shared/` directory holds Zod schemas that are the single source of truth for request and response types. Its `package.json` is given as:

```json
{ "name": "@canopy/shared", "main": "src/index.ts" }
```

The React frontend and the Lambda backend both import from `shared/` rather than each declaring its own types. According to the plan, this "makes contract mismatch impossible at compile time," since both sides compile against the same definitions.